Custom skill setup in Claude Managed Agents (beta) runs in two steps. A custom skill is expertise you write yourself, so it must first be created by uploading it to your workspace; creation returns an ID beginning with `skill_`. The second step happens when you create the agent, where that ID goes into an entry of the `skills` array:

```json
{"type": "custom", "skill_id": "skill_01AbCdEfGhIjKlMnOpQrStUv", "version": "latest"}
```